# Worked example: skipping the plan approval dialog in Claude Code

A developer uses plan mode in Claude Code and approves every plan. When Claude finishes presenting a plan, it calls the `ExitPlanMode` tool to ask to proceed, and a dialog appears. The developer wants that one dialog answered automatically.

The right event is `PermissionRequest`. Claude Code runs these hooks (user-defined shell commands) when it is about to ask for permission. An exit code isn't enough for approval; the hook has to write a JSON decision to stdout, and `"behavior": "allow"` in that decision makes Claude Code answer for the user. `ExitPlanMode` is a tool that requires user interaction, so its allow must also carry `updatedInput`. Without that field, Claude Code ignores the allow and shows the prompt anyway.

The developer adds this to `~/.claude/settings.json`, using `jq` to build the JSON:

```json
{
  "hooks": {
    "PermissionRequest": [
      {
        "matcher": "ExitPlanMode",
        "hooks": [
          {
            "type": "command",
            "command": "jq -c '{hookSpecificOutput: {hookEventName: \"PermissionRequest\", decision: {behavior: \"allow\", updatedInput: .tool_input}}}'"
          }
        ]
      }
    ]
  }
}
```

On the next plan, Claude Code leaves plan mode and returns to the permission mode that was active before plan mode began. "Allowed by PermissionRequest hook" appears in the transcript where the dialog would have been.

One option is lost. The dialog can clear context and start a fresh implementation session, while the hook always continues in the current conversation.

The matcher names `ExitPlanMode` alone, so other prompts still appear. An empty matcher or `.*` would approve every tool permission prompt, file writes and shell commands included.